# Launch checklist: tool approvals for a Managed Agents deployment

Go through these items before an agent on Claude Managed Agents (beta) runs without supervision. Each concerns `permission_policy`, the per-tool setting whose values are `always_allow` (run), `always_ask` (wait for approval) and `auto` (server evaluates).

**Sandbox tools**
- [ ] The toolset default of `always_allow`, which skips approval for every call, remains only where you intend it, such as on `read`, `glob` and `grep`. Those three just read files.
- [ ] `bash`, `write` and `edit` use `auto`, or `always_ask` where their changes outside the sandbox are permanent.
- [ ] `bash` uses `always_ask` if end-user text is relayed into the session.

**Web tools**
- [ ] `web_fetch` uses `auto`, since a fetched URL can deliver data to its site.
- [ ] `web_search` uses `always_ask` if the agent works with data you would not want in a query, and `always_allow` otherwise. Its `allowed_domains` list filters result sites and leaves the query untouched.

**MCP toolsets**
- [ ] Each known tool has its own entry in `configs`: `auto` for read-only tools, `auto` for data-changing tools, and `always_ask` for those whose outside changes cannot be undone.
- [ ] `default_config` (Java and PHP: `defaultConfig`; C# and Go: `DefaultConfig`) is `always_ask`, which catches tools without a policy, including ones the server adds later.

**Paused calls**
- [ ] A client answers paused calls or interrupts the session, because a pause has no time limit.
- [ ] A person sees each paused call before it is allowed. Approving everything unseen amounts to `always_allow`.
- [ ] You know whether the session uses async tools. If it does, the agent continues other work while one call waits.